Critical path analysis in the closing-checklist skill of Anthropic's claude-for-legal corporate-legal plugin begins from one premise: "Not all blocking items are equal." A blocking item stands between the deal and closing, but being blocking does not by itself put an item on the critical path. The skill's example compares two blocking items. A consent that takes 30 days to get is critical path, and a good-standing certificate that takes 2 days is not.